For a status line that shows tool activity and failures during a Claude Managed Agents run, a PHP stream loop (beta SDK namespace) needs two values. The tool's name is a direct property of the event announcing the call. The failure text is nested, and it should be read defensively so that a null error or message falls back to `'unknown'`. These values come from `agent.tool_use` and `session.error` events respectively:

```php
if ($event->type === 'agent.tool_use') {
    echo "Tool: {$event->name}\n";
} elseif ($event->type === 'session.error') {
    echo 'Error: ', $event->error?->message ?? 'unknown', "\n";
}
```